Telling real user demand apart from a founder's own excitement is a recurring task while a minimum viable product (MVP) is under construction. A proposed feature may reflect a genuine signal coming from users, or it may be the founder's enthusiasm presented as if it were product reasoning. When such ideas come up in the MVP stage, founders should put them to Claude for a pressure test, according to Anthropic's guide "The Founder's Playbook: Building an AI-Native Startup."